The response of List Workspaces (`GET /v1/organizations/workspaces`) in the Claude API has four top-level fields. `data` is an array of Workspace objects. `first_id` and `last_id` hold the first and last IDs in that array, each as a string or null. `has_more` is a boolean that indicates whether more results exist in the page direction that was requested.